**`managedSourcesBehavior: "merge"` and two sandbox settings**

`managedSourcesBehavior: "merge"` concerns how Claude Code handles settings that come from several managed sources. Version 2.1.257 (September 1, 2026) changed its handling of two keys, `sandbox.credentials.awsPairs` and `sandbox.ripgrep`. Each was now taken whole from the highest managed source that sets it. Before the change, the values from the different sources were combined.